A DevOps engineer runs Claude Code from a nightly script. Nobody is at the keyboard to type commands, and she wants every run to compact its conversation at the same point regardless of what individual settings files say.

For scripts and cloud environments, the tool is the `CLAUDE_CODE_AUTO_COMPACT_WINDOW` environment variable. It sets the auto-compact window, which is how full the context window can get before Claude Code compacts. She gives it a token count:

```bash
export CLAUDE_CODE_AUTO_COMPACT_WINDOW=200000
```

The variable outranks the `/autocompact` command, the `--autocompact` flag and the `autoCompactWindow` setting. If someone runs `/autocompact` while it is in effect, the command reports the override and saves nothing.

The exception is a value that isn't a usable size. Claude Code ignores such a value, and it then overrides nothing.